Fallback credit redemption is a beta feature of the Claude API, and its beta header is `fallback-credit-2026-07-01`. When a model refuses a request, the refusal can carry a credit token, and a retry on a fallback model redeems that token. The supported models are `claude-fable-5-2`, `claude-mythos-5-2`, `claude-fable-5-1`, `claude-mythos-5-1`, `claude-fable-5`, `claude-opus-5-6`, `claude-opus-5-5`, `claude-opus-5`, `claude-sonnet-5-6` and `claude-sonnet-5-5`.